# How to route `user.message` events through your application

A `user.message` event is how a message reaches a Claude Managed Agents session (beta, header `managed-agents-2026-04-01`). For sessions with async tools, a single sending function in your application can avoid two kinds of rejection and report the others clearly.

**1. Send from the application.** A credential that Anthropic issued to the agent's environment, or one limited to a single session, isn't accepted for this event. The API returns 403 or 400. Handle both statuses, and move the send into your application.

**2. Look at the session status before combining events.** At `requires_action`, the session has calls for you to answer. In that state, a request holding a `user.message` event fails with 400 if it also holds either of these:

- `user.interrupt`: give the interrupt a request of its own.
- `user.define_outcome`: answer the calls first, and define the outcome afterward.

**3. Report the causes that the sending function can't prevent.** Two more conditions produce a 400. The session may have reached its budget, which is fixed by raising or removing the budget. The workspace may not allow the session's inference geography, which is fixed by allowing it again.

**4. Keep a default branch.** Mixed events, budget, credential and geography are examples of why the API rejects a message, and other cases can occur. Pass unrecognized errors through with their status and message intact.

Status codes alone won't separate these causes. All four can appear as 400, and among them only the credential problem can appear as 403.